Sixty requests per minute, counted per organization, is the shared allowance for every Plugins API request in the Claude API that creates, changes, or deletes something. A Claude Enterprise organization whose script sets default installation settings on many plugin marketplaces draws on this one limit together with its other Plugins API writes. The endpoint that sets those defaults, and that falls under the limit, is Update Plugin Marketplace, at `POST /v1/organizations/plugin_marketplaces/{marketplace_id}`.